Lukas, a data engineer at a logistics firm, is about to call his catalog of Claude Code plugins `tools`, because it is short and obvious. A colleague points out that plenty of other authors would reach for the same word.

The colleague is right to worry. A marketplace is the `.claude-plugin/marketplace.json` file that lists an author's plugins, and its top-level `name` identifies it to users. A Claude Code user can't have two marketplaces with the same name, so a generic choice risks clashing with one a user already added from someone else. Lukas should pick a name that other authors are unlikely to choose:

```json
{
  "name": "lukas-freight-pipelines",
  "owner": { "name": "Lukas" },
  "plugins": [
    { "name": "deploy-helper", "source": "./" }
  ]
}
```